A developer of an order-help chat wrote branching code that removes the system prompt from follow-up requests and copies the model and caching settings into each one. A missed branch keeps producing 400 errors.

The SDK thread helper for message threads (beta on the Claude API) takes over that bookkeeping. A message thread holds the conversation on the server, so later turns send only new messages. In Python:

```python
client = anthropic.Anthropic()

thread = client.beta.messages.thread(
    model="claude-opus-5-6",
    max_tokens=1024,
    cache_control={"type": "ephemeral"},
    system="You are a support agent for Acme. Keep replies short.",
)

thread.send({"role": "user", "content": "Hi! I have a question about an order."})
second = thread.send({"role": "user", "content": "How long does standard shipping usually take?"})
```

On continue requests, the helper omits the create-only fields `system` and `tools`. It resends the fixed fields, such as `model` and the top-level `cache_control`, on every turn, and it adds the beta header as well.